Two requests land on the desk of an orchestra's developer. The librarian wants the Claude programme-notes writer to use a new tool from now on. The conductor wants an extra MCP server available only in the drafting run he has open right now.

Claude Managed Agents, in beta, has a different call for each scope. The agent is the shared, versioned config, and a session is one run of it.

| Request | Call | Effect |
|---|---|---|
| Librarian | `POST /v1/agents/{id}` | Updates the existing agent and bumps its version; new unpinned sessions pick it up, running ones keep theirs |
| Conductor | `sessions.update()` | Changes `tools` or `mcp_servers` on one running session; the agent object is untouched |

Neither request calls for creating a new agent. If the orchestra manages the agent with `ant apply`, the librarian's change goes into the agent's file, followed by another `ant apply`.